Last week Andre saved a new restriction for Claude Desktop at his surveying firm. It works on office desktops, yet several field laptops that rarely update ignore it.

The cause is the app version. A setting in the Enterprise Admin Console, where Anthropic hosts Claude Desktop 3P configuration, takes effect only on Claude Desktop releases that support it. A device on an earlier release gets a new restriction only after it updates.

Andre looks up the setting's key in the configuration changelog, which lists the release that added each key. He compares that release with what the laptops run and updates the ones that are behind. Until then, he treats those laptops as lacking the restriction. The update policy is on the **Telemetry & updates** page under **Organization settings > Desktop 3P**.